**Protecting against stolen user sign-ins**

How can a Claude Enterprise organization make a user's stolen sign-in harder to abuse? It can require that its covered apps be reached only from specific IP ranges. The restriction spans the entire organization and makes no exception for owners. An owner or primary owner sets this up through the Claude Enterprise IP allowlist, a beta feature.